Entries in `files` and `generated_files`, two arrays on a Claude Enterprise chat message, have similar fields in the example response for the Claude Compliance API's Get chat messages endpoint. Both carry `id`, `filename`, `mime_type`, `size_bytes` and `md5`. The `files` entry also carries `created_at`:

```json
{
  "id": "claude_file_01UaT9wBcDfGhJkLmNpQrSv7",
  "filename": "dashboard_mockup_v1.pdf",
  "mime_type": "application/pdf",
  "size_bytes": 482133,
  "md5": "56367e4d2705cc9c025ad07424e944f0",
  "created_at": "2026-04-10T08:09:10Z"
}
```